# Change request: enable Enterprise Frontier Safeguards for vendor-routed Claude requests

**Summary.** Our company uses Claude through a vendor's coding assistant and applied from the vendor's link. Anthropic approved the application. This change turns on Enterprise Frontier Safeguards (EFS), which is in beta and which the vendor supports.

**Pre-work.** Read Anthropic's explanation of what getting access changes, along with the setup guide's definitions of internal use and customer use.

**Implementation.**

1. Sign in to the Verification Portal, Anthropic's program application site, at https://portal.anthropic.com.
2. Under **Programs**, open **Enterprise Frontier Safeguards** and click whichever setup button appears, for example **Finish setup**.
3. State how each organization is used, applying those definitions.
4. Confirm the program requirements and accept the terms.
5. Ask the vendor how to set up our bucket and key. Connecting them and enabling EFS in the product is the vendor's job.

**Rollback.** We can't reverse some actions ourselves. Among them are linking another of our organizations, selecting **Customer use**, and accepting the terms. Each needs sign-off before the session begins. A related risk comes from the application stage: if we gave the wrong internal use or customer use answer for a linked cloud account, correcting it can take a support request.

**Out of scope.**

- Adding cloud resources in the Claude Console. That isn't done for requests through the vendor.
- Our own direct requests to Anthropic. The approval we hold covers them too, but their setup follows the Finish setup steps on the main EFS apply page and gets a separate change request.